**I'm fairly new to all this and I've been asked to script how we bring colleagues into our Anthropic organization. Is there an API call where I give it someone's email and they get invited?**

Yes. In Anthropic's beta organization API that operation is called Create Invite, and it invites a user to join the organization by email. You send an HTTP `POST` request to the invites path:

```
POST /v1/organizations/invites
```

Pay attention to the method. A `GET` request to this same path is a different operation, List Invites, which returns the organization's invites and doesn't create one. Create Invite takes no invite ID in its path.